# Design Note: The Browser Toolset Entry in the Beta Claude Messages API

**One entry, many members.** Browser capability in the beta Claude Messages API is declared as a family. A request adds a single object of type `browser_toolset_20260801` to `tools`, and that object stands for all of the family's members, the individual browser operations. The bash and code execution entries each have a `name`; the toolset entry has none. `cache_control` and `configs` are among its optional fields.

**Overrides are sparse.** `configs` is keyed by member name and records only departures from the defaults. Any member whose key is missing keeps its default settings. For that reason these three declarations mean the same thing:

```json
{"type": "browser_toolset_20260801"}
```

```json
{"type": "browser_toolset_20260801", "configs": null}
```

```json
{"type": "browser_toolset_20260801", "configs": {}}
```

Application code that builds the entry needs no special handling for the empty case, because leaving the field out, sending `null` and sending `{}` are equivalent.

**Keys.** The accepted member keys include `type`, `close_tab`, `double_click`, `file_upload`, `find`, `form_input`, `get_page_text`, `hold_key`, `hover`, `javascript_exec` and `key`, and the family has further members beyond these. Every key is optional, may be null, and holds the config overrides for that one member.

**Effect on the model.** The model is served the browser family's tool. When `configs` disables a member, that member is removed from the schema of the tool that the model receives. A request that disables `file_upload`, for example, gives the model a schema without `file_upload`, while members absent from `configs` run on their defaults.